Opening programs and visiting websites on a user's behalf is work that Claude's computer use tool should do only inside a sandbox, which is why the tool requires one. A developer still needs to see what is happening in there and to step in. Anthropic's computer use reference implementation meets both needs with a single mechanism: ports are mapped for viewing and interaction, while security and isolation come from putting every part of the environment in a Docker container.